**Pre-flight checklist for a per-session `model` override**

Claude Managed Agents lets a single session depart from its stored agent without producing a new agent version. The session's `agent` parameter is given the type `agent_with_overrides`, the agent's `id`, and any of five fields: `model`, `system`, `tools`, `mcp_servers` and `skills`. Overriding `model` deserves a check first, because the agent's whole `model` object is swapped out, settings included.

**Does the agent set `effort`?** That level does not follow into the session. Without `effort` in the override, the session runs at the default effort level of the model named in the override. Restate it inside the override's `model` object when a specific level matters.

**Does the new model support that level?** An unsupported effort level returns a 400 error.

**Is the agent pinned to an inference geo?** The pin is the `inference_geo` value in the agent's `model` object. An override that leaves it out clears the pin for this session, and inference follows the workspace's default inference geo.

**Is the geo permitted in the workspace?** An `inference_geo` inside the override is applied, and it is validated against the workspace's `allowed_inference_geos` at session creation.

With both settings restated, the Python SDK call reads:

```python
session = client.beta.sessions.create(
    agent={
        "type": "agent_with_overrides",
        "id": agent.id,
        "model": {
            "id": "claude-opus-5-6",
            "effort": effort,        # a level this model supports
            "inference_geo": geo,    # one of allowed_inference_geos
        },
    },
    environment_id=environment_id,
)
```